Forgiving and Helpful are the fourth and fifth Distribution Design principles in `marketplace-considerations.md`, the marketplace guidance of the plugin-dev plugin's command-development skill. A Claude Code slash command distributed through a marketplace is forgiving when it anticipates and handles user mistakes. It is helpful when it has clear errors, good defaults and excellent documentation.